An accounting lecturer, Dr. Okafor, is building a class exercise that asks what drove Apple's net sales in fiscal 2023. He plans to feed a model only the consolidated financial statement PDFs.

The Claude Cookbook recipe "Using Haiku as a sub-agent" uses exactly those files, passing each one as page images to a separate Claude Haiku 5.5 call through the Claude API in Python, and it shows their limit. The PDFs lack Management's Discussion and Analysis (MD&A), segment commentary and management's narrative on what drove net sales. In the sample output, the Claude Haiku 5.5 sub-agent for Q4 FY23 extracted sales by category and by geographic segment, then noted that the MD&A section of the Form 10-K or the earnings press release would have to be reviewed to get the drivers. Dr. Okafor needs one of those documents if students are to see management's explanations.